`ProspectorCompany` queries in Common Room, which cover companies not yet in the workspace, return only `id` and `name` by default. The Common Room prospect skill therefore has Claude ask for more fields in the query itself, so that no second call is needed:

```
primaryWebsite, employees, revenueRange, subIndustry, technologies, raised, location
```

Afterward Claude runs a quick web search on the top 3–5 companies for recent news such as funding, product launches and leadership changes, which Prospector doesn't cover, and adds the findings as brief annotations beside each company.